**Six read-only values that describe an agent's web fetching**

Six read-only attributes report how an agent's web fetch tool is configured when agents are read with the Anthropic Terraform provider. The domain lists are `allowed_domains` and `blocked_domains`, each a List of String. A Number named `max_content_tokens` and a Boolean named `enabled` are the two scalar values. The remaining pair are Attributes blocks: `permission_policy`, the permission policy for tool execution, and `url_sources`, which says which sources contribute URLs the tool may fetch. In the `anthropic_beta_agents` data source, all six sit under this path:

```text
items.tools.agent_toolset_20260401.configs.web_fetch
```